Three Amazon-related options confuse the developer of a concert ticketing assistant, who searches the Anthropic crate for a separate Cargo feature per option and can't match the names up.

The Anthropic Rust SDK (in beta) has two features and three modules for them, all imported from `anthropic::platforms`. One feature, `bedrock`, covers both Amazon Bedrock endpoints. Claude Platform on AWS is a different platform with its own feature.

| Target | Feature | Module |
| --- | --- | --- |
| Amazon Bedrock (`bedrock-mantle`) | `bedrock` | `bedrock_mantle` |
| Amazon Bedrock (`bedrock-runtime`) | `bedrock` | `bedrock` |
| Claude Platform on AWS | `aws` | `aws` |

If the ticketing assistant uses `bedrock-mantle`, the developer runs `cargo add anthropic --features bedrock` and imports `bedrock_mantle`. If it uses Claude Platform on AWS, the command is `cargo add anthropic --features aws` and the module is `aws`.